Working Groups and Interest Groups in the Model Context Protocol (MCP) community have two purposes, according to SEP-1302, a proposal created on 2025-08-05. The first is to provide high-signal spaces for discussion, where people who opt into notifications and meetings find most content relevant. The second is to create norms, expectations and single points of involved leadership for progress toward concrete deliverables. The proposal also intended this structure as the foundation for cross-group initiatives, such as maintaining a calendar of live meetings.